**Q: Odd one: with masked AWS keys in the Claude Code sandbox, `GetCallerIdentity` works but my other STS and IAM calls don't get re-signed. Bug?**

It is intended behavior. For AWS STS and IAM, the sandbox proxy re-signs only `GetCallerIdentity` calls, since other calls can return credentials that the sandbox can't mask. To allow more, put the host's exact name in the `injectHosts` list of the access key ID's `mask` entry in `sandbox.credentials.envVars`:

```json
{
  "name": "AWS_ACCESS_KEY_ID",
  "mode": "mask",
  "injectHosts": ["sts.us-east-1.amazonaws.com"]
}
```

Setting `injectHosts` replaces the default, so add every other host this key uses to the same list. Each listed host must also be allowed by `sandbox.network.allowedDomains`. Before opening it up, remember that credentials returned by those calls may be ones the sandbox can't mask.